**`plugins.retrieve` as the last step after server errors (Python)**

`client.organization.plugins.retrieve` (`GET /v1/organizations/plugins/{plugin_id}`, scope `read:plugins`) returns one plugin from the Claude Enterprise Plugins API. Call it before abandoning a served-version change that returned `5xx`, because the version might have changed anyway. The change is safe to repeat, so retry first with backoff, up to your own limit. A `503` is usually temporary, such as an unavailable scan result; if it persists, choose another version or contact support.

```python
client = anthropic.Anthropic()

plugin = client.organization.plugins.retrieve("plugin_01Hq3vX8kZcN2mB7pR4tY9wL")

print(f"served_version_id: {plugin.served_version_id}")
```